A consultancy's inventory tool loops over every organization ID it has stored and gets not-found errors for several. It calls the Compliance API's Security posture results endpoint, `GET /v1/compliance/organizations/{organization_id}/security_posture`, which expects the `uuid` of a linked organization from List organizations.

Check the ID first. A 404 follows when it is not a UUID, matches no organization, or matches a deleted one. The parent organization, an organization under a different parent, and one outside a single-organization key's coverage also give 404.

Availability comes next. The organization may not be on Claude Enterprise, or Security posture may be unavailable to it, as for a Claude Console organization. Its Security posture page may be turned off, or the endpoint may not serve it even though the feature is available. Finally, the availability check itself may have failed, in which case a later request can succeed.